**Update procedure in the httpx-aiohttp NOTICE.md**

The NOTICE.md in `src/anthropic/_vendor/httpx_aiohttp/` explains how to update the copy of httpx-aiohttp vendored in the Anthropic SDK for Python. It says to re-copy the code from upstream and then re-apply any listed modification that upstream still lacks. Any other edit is to be recorded under the Modifications heading, which already lists the provenance headers and two changed `AIOHTTP_EXC_MAP` entries.